**Q: #DIV/0! all over my DCF. Fix?**

Wrap the divisions in an IF check. The troubleshooting guide of the dcf-model skill, part of the model-builder agent plugin in Anthropic's anthropics/financial-services repository, attributes #DIV/0! errors to division by zero or to empty cells. Its solution is to add IF statements that handle zeros, following this pattern:

```
=IF([Divisor]=0,0,[Numerator]/[Divisor])
```

The bracketed names are placeholders for your own cell references. When the divisor equals zero, the formula returns 0, and in every other case it divides the numerator by the divisor as normal.